Labeling the diffs from a measured Claude API latency search begins with each lever's status in the options table, the list with one row per lever looked at. Kept, dropped and can't tell map to "measured" for a change that has met the eval and to "quality not checked" for one that has not yet done so. The remaining status, "not tried", maps to a single tag whatever reason is given for it: "proposed".